Two weeks before his thesis is due, a graduate student decides he won't need Claude Max next month. He has set a phone reminder to cancel on the morning of his billing date, afraid that cancelling sooner would cut him off mid-draft. That plan could cost him money. Cancelling a Claude Pro, Max, or Ultra subscription takes effect at the end of the current billing period, and the paid plan remains usable until then. To avoid being charged for the next billing period, he has to cancel at least 24 hours before the next billing date. The safer move is to cancel today on the platform where he signed up, then keep working with Claude Max through the rest of the period he has already paid for.